**claude-automation-recommender**

`claude-automation-recommender` is a skill in the claude-code-setup plugin, published in Anthropic's GitHub repository anthropics/claude-plugins-official. It analyzes a codebase and recommends Claude Code automations tailored to that codebase, across five types: hooks, subagents, skills, plugins and MCP servers. The skill is defined in `plugins/claude-code-setup/skills/claude-automation-recommender/SKILL.md`, and its frontmatter lists four tools:

```yaml
name: claude-automation-recommender
tools: Read, Glob, Grep, Bash
```